`upstream.allowed_ips`, found in `config/mcp-proxy.yaml`, is how the proxy of an MCP tunnel (Claude Platform, research preview) is permitted to dial a legitimate upstream MCP server whose address lies outside the RFC1918 private ranges. Add the narrowest CIDR that covers the address. The list takes the place of the default, so keep the private ranges that your other upstream servers use. Replace the placeholder with your range:

```yaml
upstream:
  allowed_ips:
    - 10.0.0.0/8
    - 172.16.0.0/12
    - 192.168.0.0/16
    - <narrowest-covering-cidr>
```